# Letter to a New Teammate: Where the Depth Setting Lives

Welcome to the team. You asked why our Python calls to the Claude API set thinking depth in different places, so here is what to expect in the codebase.

In scripts for older Claude models you will see `thinking={"type": "enabled", "budget_tokens": 4000}`. That is a fixed budget, and it is how those models get extended thinking. Keep the number at 1024 or more and below `max_tokens`. Do not copy it into code for Fable or Mythos 5/5.1/5.2, Opus 4.6+ or Sonnet 4.6+, where adaptive thinking is the mode to use.

With adaptive thinking you choose an effort level: `low`, `medium`, `high`, `xhigh` or `max`. It goes in a separate `output_config` argument and never inside the `thinking` dictionary:

```python
response = client.messages.create(
    model="claude-opus-5-6",
    max_tokens=16000,
    thinking={"type": "adaptive", "display": "summarized"},
    output_config={"effort": "xhigh"},
    messages=[{"role": "user", "content": "Find the flaw in this proof: ..."}],
)
```

On Claude Opus 5.6, Claude Sonnet 5.6 and Claude Opus 5.5, effort is the depth control, and it starts at `medium`. Thinking never turns off on them. Omitting `thinking` equals sending `{"type": "adaptive"}`, and either a budget or `{"type": "disabled"}` earns a 400 whatever the effort.

Watch out when you touch jobs written for Opus 4.7 or Opus 4.8. A missing `thinking` argument means no thinking on those two models, but on Claude Opus 5 it means adaptive thinking. To keep such a job quiet on Claude Opus 5, send `{"type": "disabled"}` with effort at `high` or lower. Combining it with `xhigh` or `max` returns a 400.